Documents, queries and statistics each appear in one tool name within a three-tool group on the Claude marketplace. The names are `unified_retrieval_document_retrieval_tool`, `unified_retrieval_query_gen_tool` and `unified_retrieval_statistics_retrieval_tool`. This group is the unified retrieval set of the Meltwater MCP server, which links AI tools and workflows to Meltwater's media and social intelligence for users with an active Meltwater subscription.